**Q: So once structured outputs is switched on, Claude's JSON can never be broken and I can delete my error handling, right?**

Keep it. The promise of valid, parseable output covers responses that finish normally. A refusal (`stop_reason: "refusal"`) may not match your schema, and a response that stops with `stop_reason: "max_tokens"` may be incomplete, so check `stop_reason` before parsing.

It also helps to know what you switched on. "Structured outputs" is the Claude API's umbrella name for two features: JSON outputs (`output_config.format`), which shapes Claude's response, and strict tool use (`strict: true`), which holds tool inputs to their schemas. Neither is a tool you declare. They enhance the Messages API's response format, its tool parameter validation, or both.